Every Monday, the office manager at a dental clinic logs into a supplier's website to reorder gloves and masks. The clinic's contractor wants Claude to do the clicking and assumes the web session will happen somewhere on Anthropic's side.

The feature that fits is the Claude API's browser use tool, and it is a client-side tool: the browser belongs to the contractor's application. Claude requests actions such as `navigate`, `read_page` or `left_click`, the application carries them out in the browser it runs, and it sends the results back so Claude can choose the next step.

```json
{"type": "browser_toolset_20260801"}
```

That `tools` entry needs no beta header. It works on Claude Opus 4.8 and later, Sonnet 5 and later, Haiku 5.5, and Fable and Mythos models, and it isn't available in Managed Agents.